**Are there tools that help investigate suspicious or insider behavior involving Claude?**

Two examples among the integrations built on the Claude Compliance API, which is available to Claude Enterprise plans and Claude Platform customers, are Above Security and Artemis Security.

Above Security brings enterprise Claude activity into its AI-powered insider risk platform: claude.ai chats and Claude Code, Cowork and remote Cowork sessions. The integration is read-only and privacy-preserving, and it gives security teams evidence-grounded, automated investigations of how people use Claude.

Artemis Security ingests Compliance API data to detect and investigate malicious behavior, correlating Claude activity with the rest of the environment. Each has a setup guide. Conversation content isn't available through the API for Claude Platform.